The on-call administrator at a video production house gets a ticket: an agent that should be reading scripts from S3 is silent. Every call that sent it a message succeeded, so the request logs show nothing wrong.

The place to look is the session's `session.error` events. In a Managed Agents session on Amazon Bedrock (beta) that has an `s3_mount` or `s3_object` resource, the Send Events request (`POST /anthropic/v1/sessions/{session_id}/events`) does not wait for the sandbox and succeeds even if the sandbox does not start. In such a session, `session.error` events report a mount that failed, a copy that failed, or a `working_directory` that cannot be created. They can report other causes too, so an alert rule should not assume those three are the only ones. The administrator does not need to resend accepted messages, because the session keeps them.